**`defaultMode: "bypassPermissions"` in Claude Code project settings**

`defaultMode: "bypassPermissions"` stopped having an effect in `.claude/settings.json` and `.claude/settings.local.json` as of Claude Code 2.1.257 (September 1, 2026). In either file, this value was ignored, the same treatment that `"auto"` gets there:

```
"defaultMode": "bypassPermissions"
```

The mode remained usable by other routes: setting it in user settings, setting it in managed settings, or passing the `--permission-mode` flag.